**Q: In the Anthropic Python SDK, if a constructor argument is passed and the matching environment variable is also set, the argument wins, doesn't it? And how should my helper send a bearer token?**

It does win. CLAUDE.md, the contributor guide of anthropics/anthropic-sdk-python, says that an explicit constructor argument beats an environment variable, and it tells contributors to read the variable only when the argument is `None`.

For the bearer token, the same guide says that a helper which authenticates this way uses a scoped sub-client obtained from `_copy_client_with_bearer_auth`. Passing the token through per-call `extra_headers` is the approach it rules out, so get the sub-client and let the helper work with that.